**New tools on the test writer, same behavior from the lead**

After a team adds tools to its test-writing agent, the engineering lead agent still delegates to the earlier definition. That is expected in the Claude Managed Agents beta: the lead was saved as a snapshot holding the subagent versions resolved at that time. Picking up the change means updating the lead agent itself so its `subagents.predefined_agents` list points at the new version. When the update sends the list, an entry without `version` pins to the latest one. Amazon Bedrock has no `multiagent_20261001` type, where this list lives.